On a Team or Enterprise plan, a user may have to confirm every call to Microsoft 365 connector tools such as `outlook_send_mail`, `outlook_create_event` or `teams_send_chat_message`, with no way to let Claude proceed unprompted. That lasts until an admin sets the tool to Always allow on or after November 9, 2026, or until removal on or after December 9, 2026. First-time installs after November 9, 2026 escape it, while organizations with HIPAA enabled are left out of the changes to default blocks and limits. The cause is the Always allow limit on 11 Outlook, Calendar and Teams tools.